Tomasz volunteers as coordinator of a small tutoring group. He has put off mapping how the program works because he assumes he first needs to gather attendance sheets, reports and planning documents, most of which don't exist.

He can skip that step. To draw a theory of change in chat (the causal chain from a program's inputs to its impact), Claude needs no uploaded files. A sentence or two is enough if it covers three things: who the program serves, what it does, and what outcome it aims for. Tomasz could type: "We give free twice-weekly reading tutoring to primary school children, and the goal is better reading scores. Show me our theory of change. Where are the weak links?" Claude fills in the causal logic between the activity and the goal, and the closing question directs its attention to the arrows.